A deputy general counsel plans three adjustments to how his team handles vendor contracts and asks what each will alter in later work.

The `/commercial-legal:customize` skill in the commercial-legal plugin of Anthropic's claude-for-legal repository tells Claude to explain downstream effects before writing a change, and it gives three examples.

- Lowering the liability cap fallback from 12 months to 6 months: "`/review` will now flag anything above 6 months as a deviation; existing deal-debrief entries stay as logged."
- Adding a new escalation approver: redlines beyond the user's own authority route to that approver, and `/escalation-flagger` includes them by default for the matching risk band.
- Moving risk posture from middle to aggressive: "I'll accept more vendor-friendly positions without flagging them and shift the `[review]` bar higher."

Since the skill handles one change at a time, he would hear each explanation and confirm it separately.